**If my primary MCP server goes down mid-conversation, can the next turn of a message thread point `mcp_servers` at a backup URL?**

No. In a Messages API message thread (beta), the only part of `mcp_servers` that may differ between requests is each server's authorization token. Everything else in it is fixed, so a different URL returns a 400 `thread_fingerprint_mismatch`. To fail over, start a new thread: send the full conversation in a create request that lists the backup server.

Fixed doesn't mean remembered, though. The API stores neither MCP server URLs nor their tokens, so `mcp_servers` has to be included on every request of the thread that uses those servers, continue requests included.